**Q: Which Compliance API update shows someone changing whether members can send Anthropic feedback about Claude?**

That is `product_feedback_enabled`. It appears as an entry in the `updates` array of a `ClaudeOrganizationSettingsUpdated` activity from `GET /v1/compliance/activities`, and it records a change to the setting that lets members share product feedback with Anthropic.

Its `previous_value` and `current_value` are optional booleans that can also be null. A null `previous_value` tells you the setting had not been set for the organization before this change, so handle it separately from an explicit `false`:

```json
{
  "type": "product_feedback_enabled",
  "previous_value": null,
  "current_value": false
}
```